**Claude Design: goal and first-week use**

Claude Design is an Anthropic product with a two-part stated goal. The first part is letting users explore more directions than a deadline usually allows. The second is making the handoff to polish or build as easy as possible. Anthropic said in the article "Claude Design now stays on brand for daily work" that this goal had not changed but now served many more people, and it reported that over one million people used Claude Design in its first week.